**When a region gives up verifying a bucket**

A region retries verification of the end customer's Cloud Storage bucket for Claude on Google Cloud's Agent Platform, but it can stop before the bucket ever passes. The reasons are kept as the checks that failed on the last reported attempt, listed in `failed_checks`. In the Google-managed data controls that the Claude API returns for a user profile (beta), such a region appears in `storage.status` with `type: "failed"`, an object named `BetaGoogleManagedStorageRegionFailed`. A region that is still verifying reads `pending` instead.